`chat_message:write` is the scope that the Zoom plugin's team-chat skill names for sending a message through the Zoom Team Chat API at `POST https://api.zoom.us/v2/chat/users/me/messages`. A scope is a permission granted to an app's authorization. The skill's example "Send Your First Message" places scopes under its common pitfalls, with the instruction "Use the correct scopes". The Zoom plugin is a partner-built Claude plugin in the GitHub repository anthropics/knowledge-work-plugins.